Having fetched a claude.ai chat's messages, a landscaping firm's developer can see that a site photo, a planting spreadsheet and a written proposal belong to it. All she has are names and IDs, though, and her project-folder tool needs the actual content.

In the Compliance API, each of a message's three arrays has a matching content endpoint. The Get chat messages response tells her which endpoint and which identifier to use:

- An entry in `files`, such as the uploaded photo: pass its `id` to the content endpoint for `files`.
- An entry in `generated_files`, such as the spreadsheet made through tool use: pass its `id` to the endpoint for `generated_files`.
- An entry in `artifacts`, such as the proposal: pass its `version_id` to the endpoint for `artifacts`.

The array that listed the entry decides the endpoint. These calls need Claude Enterprise and a Compliance Access Key with `read:compliance_user_data`.